To get a reply from Claude on Google Cloud's Vertex AI, a server has to show that it is authorized, say which model should answer, supply what the user wrote, and cap the length of the output. Authorization comes from Google Cloud credentials, the choice of model from the model name, the user's text from the messages list, and the cap on generated tokens from max tokens. None of these four items is optional in a Vertex AI request to Claude.